Email invitations let you give specific people access to a Claude artifact. The feature is in beta on Pro, Max, Ultra, Team, and Enterprise plans. The invited person signs in to Claude with the email address you used and opens the artifact at the access level you assigned. An invitation works only for the person it was sent to, which sets it apart from the "Anyone with the link" option.